**Q: Front-end feature, intent accepted. How do I get from there to a mockup and then working code under the AI-native SDLC playbook?**

Use Claude Design, which is in beta, for the mock, and Claude Code for the build. Claude Academy's AI-native SDLC playbook treats front-end work as the clearest example of its requirements and design play. The product owner does the design steps, and they begin only after `intent.md`, the file describing what was asked for, has been accepted:

1. Mock up the design in Claude Design (beta), working from `intent.md`.
2. Iterate on the mock.
3. Export it to Claude Code, which is where the feature gets built.